**Q: New to this. What has to be on my machine before I can use Promptfoo for the Text-to-SQL cookbook's evals, and do I have to install promptfoo itself?**

You need node.js and npm installed on your system, since Promptfoo requires both. For promptfoo itself there are two options: install it using npm, or run it directly using npx. The evaluation guide for the Text-to-SQL with Claude cookbook, in Anthropic's claude-cookbooks GitHub repository, takes the second route, so its commands begin with `npx promptfoo@latest`. One example is its command for viewing results:

```
npx promptfoo@latest view
```

For help installing node.js and npm, the guide links to https://docs.npmjs.com/downloading-and-installing-node-js-and-npm, and for Promptfoo's official documentation it links to https://www.promptfoo.dev/docs/getting-started.